Four levels of work item, read from the bottom up, are subtasks, tasks, epics and projects. A subtask falls under a task, a task under an epic, and an epic under a project. This structure is the "full hierarchy" named among the key features of Saga — Project Tracker for AI Agents, a Claude marketplace plugin that AI assistants use to track their work.